**Decision record: tune effort on Claude Opus 5.5 before building a subagent setup**

**Context.** A team runs a repository coding agent on Claude Managed Agents with Claude Opus 5.5 at `medium` effort, its default. One option is to add Claude Haiku 5.5 subagents at `medium`. The other is to stay on one model and send some tasks to `low` effort.

**Evidence**, from Anthropic's 134-task coding benchmark:

- *Price of a pass.* Claude Opus 5.5 alone paid $6.63 USD per passed attempt at `medium` and $2.92 USD at `low`. Subagents landed between them: $4.81 USD with a delegation prompt, $4.86 USD without. The cheapest setup passed least often, 63.0% at `low` against 72.1% at `medium`.
- *Subagents against an effort mix.* Splitting tasks between `low` and `medium` traces a straight line between those two results. At the same cost, subagents passed 0.5 percentage points more than the line with the prompt (2.3 fewer to 3.2 more) and 1.1 more without it (1.2 fewer to 3.3 more). Both intervals include zero.

**Decision.** Try the effort mix first, since subagents were neither above nor below it.

**Reasons to revisit.**

- The mix is a calculation. Anthropic never ran it, so the team must measure its own.
- The evaluation's rules weighed on subagents. It voided attempts when it could not confirm that its safety checks saw every step. With the prompt, the reported gap to `medium` alone was 4.2 points. Redoing that configuration's part of the affected run gave 3.6 (1.0 to 6.3), and excluding safety-stopped and voided attempts on both sides gave 1.7 (4.4 fewer to 1.1 more). Some of the loss is due to those rules, and some remains without them.